**`integration_user_connected` and `integration_user_disconnected` (Compliance API)**

These two activity types appear in the Compliance API activity feed, which is read with GET `/v1/compliance/activities`. `integration_user_connected` records that a user connected to an integration, and `integration_user_disconnected` records that a user disconnected from one. Both carry an `integration_type` field naming the kind of integration involved. Example values are "github", "gdrive", "slack", and "mcp", which stands for a remote MCP (Model Context Protocol) server. The field is an optional string and can also be null, so it may be missing or empty on a given activity.